Kenji, a data engineer, starts his team's AI job by hand instead of from a merge request. He expected Claude to comment on the change he had in mind, but no comment appeared. Token permissions and the enabled tools both checked out.

In Claude Code for GitLab CI/CD, a beta integration maintained by GitLab, missing context is another reason a job can't write comments or open merge requests. Kenji should confirm one of two things: the job runs in the context of the merge request, or it receives enough context through the `AI_FLOW_*` variables. One of these, `AI_FLOW_INPUT`, can be fed into the prompt, with a fallback text when it is empty:

```yaml
script:
  - >
    claude
    -p "Task: ${AI_FLOW_INPUT:-'Review and update code as requested'}"
    --allowedTools "Bash Read Edit Write mcp__gitlab"
```

Triggering the job on merge request events is one of the supported ways to start it.